**Billed reviews can follow from adding a repository**

Code Review charges can begin in a repository simply because it was added to a Claude organization's **Repositories** table. Changing when reviews run, or turning Code Review off for that repository, changes this. The table holds each repository's **Steward** setting, and a missing repository joins it through the **Add** button, a GitHub account connection if prompted, and a selection. It is located at claude.ai/admin-settings/claude-ship (**Organization settings > Claude Ship**), the starting point for enabling PR Steward, which commits Claude's fixes to pull requests.